Someone checking how the agent behind a Managed Agents session on Amazon Bedrock is configured finds that configuration nested in the retrieved session. The sample response shows the agent's `name`, `description`, `system` prompt, `model`, `tools`, `skills`, `mcp_servers`, `multiagent` setting and `version`, along with a `type` of `agent` and an `id` that carries the `agent_` prefix there. All of these belong to the `agent` object in the example returned by Get Session (Amazon Bedrock), a beta Claude API endpoint.